**Listing the Plugins of a single marketplace**

When only one plugin marketplace matters, a Claude Enterprise organization (without HIPAA readiness enabled) can narrow the Claude API's Plugin listing to it instead of reading Plugins from every organization and personal marketplace. The request names the marketplace by an ID that starts with `marketplace_`, for example:

```
GET /v1/organizations/plugins?marketplace_id=marketplace_01HxQ3v9KpZ2mTn8RwLc4Ys7
```

This filter on the List Plugins endpoint is the optional query parameter `marketplace_id`.